Task Manager for GoHighLevel is one of the MakeBox plugins for GoHighLevel and is listed in the Claude marketplace. Its listing describes how the MakeBox plan works across these products: "One MakeBox plan covers all the tools and all MakeBox plugins for GoHighLevel." By that statement, the same plan applies to this task plugin, to the other MakeBox plugins for GoHighLevel and to the full set of MakeBox tools.